Trying to take a workspace off a telemetry destination's list when the workspace is absent from that list yields HTTP status 404 from the Claude API. A script that cleans up workspace lists should expect this status for any `workspace_id` that the destination doesn't currently list. The behavior belongs to the Remove a Telemetry Destination Workspace operation, whose route is `DELETE /v1/organizations/telemetry_destinations/{destination_id}/workspaces/{workspace_id}`.